**Beginner question: in the ZDR column, what does a "qualified" feature hold on to that a plain "Yes" feature doesn't?**

It holds a minimal, documented set of technical data. A "Yes (qualified)" rating in Anthropic's feature eligibility table means the Claude API feature can be used under a legacy zero data retention (Legacy ZDR) arrangement, and that what it retains does not include your prompts or Claude's outputs.

Two features show what that data looks like. Cache diagnostics (`/v1/messages` with `diagnostics`) briefly retains a fingerprint of cryptographic hashes and token-count estimates so that it can compare against the next request. Structured outputs caches only the JSON schema, for up to 24 hours since last use.